So that field names in SDK calls and resource files are looked up instead of guessed, the CLAUDE.md of the Sentry triage quickstart (`managed-agents/sentry` in anthropics/claude-quickstarts) has Claude begin any setup or debugging request by loading the complete Managed Agents API reference. That reference covers agents, sessions, environments, events, webhooks, deployments, vaults and memory stores, and it arrives through the `/claude-api` skill. After that, Claude reads `./skill.md` and takes the user through the checklist there, item by item in order.